Registering a Kubernetes cluster with Claude Workload Identity Federation (WIF) requires knowing its OIDC issuer URL. The answer is the `issuer` field of the cluster's discovery document:

```bash
kubectl get --raw /.well-known/openid-configuration | jq -r .issuer
```

A kubeadm cluster will typically print `https://kubernetes.default.svc.cluster.local`. As a prerequisite for WIF, the API server needs an issuer configured, something most distributions already do out of the box. The flag responsible is `--service-account-issuer`.